A nightly Rust job asks Claude for long product manuals. After the developer raises the output limit to 64,000 tokens, the ordinary `create()` call returns an error. Nobody watches the job run, so showing text live seemed pointless.

The Anthropic Rust SDK (in beta) returns an error when a reply with a large `max_tokens` value isn't streamed. Such requests should go through `create_stream()`. The job need not handle individual events: it can call `accumulate()`, which builds the message, skip the event loop, and wait for the finished result.

```rust
let params = MessageCreateParams::builder()
    .model(Model::ClaudeOpus5_6)
    .max_tokens(64_000)
    .messages([question])
    .build();
let stream = client.messages().create_stream(params).accumulate().await?;
let message = stream.final_message().await?;
```

Here `question` is the user message asking for the manual, and `message` is the completed reply.